A response with `remote_sessions_not_enabled` has status `403` and this message, where the braces mark the part that varies:

```text
adding {repositories, Plugins, credentials, or domains} through the Claude Tag API is not enabled for this organization
```

The Claude Tag API (beta, Claude Enterprise organizations only) sends it to an organization that isn't enabled to run Claude's sessions in the cloud. Such an organization can't add repositories or plugins to a Claude Tag Bundle, and it can't add or update credentials or domain entries. Ask your Anthropic account team what can change.